**Q: Pressing `y` in Claude Code's `/plugin` uninstall prompt does nothing. Bug?**

It's an intended change. Claude Code 2.1.326 (November 16, 2026) turned the `/plugin` questions for uninstalling, removing and switching into lists. You answer them like this:

- Move to the option you want with the arrow keys.
- Press Enter to choose it.
- Press Esc to cancel.

The single-letter keys `y`, `n` and `u` stopped answering those questions in that release, which is why your `y` had no effect. To uninstall the plugin, highlight the choice with the arrow keys and confirm it with Enter.